Responding to `idp_hint=claude`, the parameter that Claude adds to its authorization request after a click on **Continue with Claude**, leaves a connector developer two options when the person is logged out. The authorization server can redirect at once to Claude's approval page, or it can display an optional Continue with Claude page so that people see the developer's site first. Under both options, the server acts on the parameter a single time for each request it has saved, which prevents a redirect loop. Signing in with Claude is in beta.